**Q: Surely `effort_supported: true` is all it takes to switch on effort for a model we added to self-hosted Claude Managed Agents?**

Only when the model already has built-in levels and a built-in default. If it has no built-in levels, the `models.settings` entry also needs `effort_levels`, picked from `low`, `medium`, `high`, `xhigh`, and `max`. If it has no built-in default, add `effort_default` too. That default is the level a session gets when its agent names none, and it has to be one of the values in `effort_levels`.

```yaml
models:
  settings:
    acme-sonnet:
      fast_supported: false
      effort_supported: true
      effort_levels:
        - low
        - medium
        - high
      effort_default: medium
```

Here, `effort_default: max` would be invalid, because `max` isn't in the list.